`claudeAiImport`, the history import feature for third-party (3P) deployments of Claude Desktop, gained a confirmation step in v1.30096.1 (2026-08-13). An imported session asked the user to confirm once, with Trust and resume, before Claude continued it for the first time. Sessions imported before that update were subject to the same confirmation.